**Q: WSL policy check in Claude Desktop: once at install, or more often?**

More often. In Claude Desktop 18.19841.0 or later, the check for a Code session in WSL runs each time Claude Code starts in WSL. At every such start, Claude Desktop asks Claude Code whether it applies the policy values that your organization set for Claude Desktop.

Startup isn't always the only moment. When Claude Code answers no, Claude Desktop 19.56994.0 or later repeats the question after each turn of the session. On versions from 18.19841.0 up to that release, the question is asked when Claude Code starts in WSL.